**Why an attribute can go missing from a `<channel>` tag in Claude Code**

If a channel server sends a routing value and the matching attribute never shows up on the `<channel>` tag, the key's spelling is one thing to check. Claude Code channels (MCP servers that push events into a session, currently in research preview) discard, with no warning, any key that has a hyphen or another character outside letters, digits and underscores. The restriction applies to the `meta` param of the `notifications/claude/channel` event. Renaming `run-id` to `run_id` makes the key a valid identifier.

```ts
// TypeScript: both keys are valid identifiers
meta: { severity: 'high', run_id: '1234' }
```